Code review stalls on a pull request at a bicycle-sharing company. The change adds a staging job that reads the production organization's Claude Enterprise security controls, and a reviewer worries that an automated read finding directory sync still off could cancel the exception an administrator recorded for it.

That exception is a Security posture attestation, here an accepted risk on a failing check, which appears with the `status` `failed_check_accepted_risk`. The job calls `GET /v1/compliance/organizations/{organization_id}/security_posture` in the Compliance API. The call evaluates every control and reports the result, and it ends no attestation. It stores no result either.

The reviewer should expect one side effect: a request that passes the key, scope and version checks without a query parameter records a `compliance_api_accessed` activity. If the entry later looks different, the read is not the cause. An end date may have come, or Anthropic may have reworded the current value.